Each outcome of a prior authorization review calls for different closing details. A pending case needs a response deadline and a list of the documentation required. A denied case needs appeal rights information and specific reasons tied to policy references. An approved case needs its authorization number and valid dates, the approved services, any limitations and a short rationale. Anthropic's Prior Authorization Review Skill tells Claude to display the matching set in the final summary of its Decision & Notification subskill.